Aiko's gateway used to choke on newer request options, so her predecessor told Claude Code to stop sending them. The gateway sits in front of the runners in her university lab's self-hosted environment, the Claude Code feature (public beta, Team and Enterprise plans) that runs cloud sessions on an organization's own machines.

A test session in auto mode, with Claude Code v2.1.341 or later on both runner and session, logs an `auto mode server check` line ending `off reason=betas_off`. At least one model request went without the server-side classifier review. Once the proxy or gateway accepts beta features, Aiko removes `CLAUDE_CODE_DISABLE_EXPERIMENTAL_BETAS` wherever it is set, starting with the test runner. She restarts that runner and tests in a new session. If she finds that the variable isn't set at all, the next step is to report an issue.